**Fallback credit error: must be redeemed by continuing**

```text
fallback_credit_token: this token must be redeemed by continuing the partial response (append the assistant content from the refusal)
```

In Claude's fallback credit beta (`fallback-credit-2026-07-01`), a retry redeems a token from a refused request. This 400 `invalid_request_error` means that server tools ran before the refusal. The fix is to continue the partial response: append the assistant content from the refusal to the retry and send it with the token.